A data engineer at a biotech lab is designing warehouse tables for Claude Science conversations. She planned two calls per conversation, one for metadata and one for messages.

With the Compliance API for Claude Enterprise, the local session messages endpoint (`/v1/compliance/apps/sessions/local/{session_id}/messages`, for sessions on users' machines) delivers both. The response has three top-level fields:

* `session` is an envelope with `type` `compliance_local_session`, plus `id`, `organization_uuid`, `workspace_id`, `user`, `product_surface`, `created_at`, `updated_at`, and `tags`.
* `data` is a paginated array of `compliance_local_session_message` records.
* `next_page` is the pagination cursor, and it is `null` at the end.

The envelope can populate a sessions table, where `product_surface` is `claude_science` for her case, and `data` fills a messages table linked by the session `id`. One gap remains: `user.email_address` is always `null` on this endpoint, so email addresses need the list or retrieve endpoint.